**Trying a second approach without re-explaining everything**

Nadia spent an hour teaching Claude Code how her game's save system works. To test an alternative design, she usually opens a fresh session, pastes a summary and approves the same permissions again.

The `/fork` command replaces that routine. It copies the current conversation into a new background session, which appears as its own row in agent view (`claude agents`, in research preview), while the original keeps running. The copy starts with the whole conversation up to that point. It also carries over the model, permission mode, effort level, and any directories or "don't ask again" permission grants she added during the session.

Sessions started with launch flags the copy wouldn't inherit, such as a `--tools` allowlist, can't be forked. With agent view turned off, `/fork` starts a forked subagent instead.